`/demand-draft`, a skill in the litigation-legal plugin of Anthropic's claude-for-legal GitHub repository, turns a completed demand intake into a Word letter. It uses the `docx` skill to write its primary output to this path, where `[slug]` identifies the demand and `[N]` is the version number:

```
~/.claude/plugins/config/claude-for-legal/litigation-legal/demand-letters/[slug]/draft-v[N].docx
```

The file is formatted as a letter. It holds the letterhead or sender address block, the date, the recipient address block, a Re: line, the salutation, the body, the closing, and the signature block given in the intake.